**Resuming after a pause by risk detection or an administrator**

Resuming an agent is limited to administrators in two cases on a self-hosted Claude Managed Agents server: when risk detection paused the agent, and when an administrator paused it. Other users can't lift either pause and have to ask an administrator. An agent that still meets the rule for pausing agents automatically can be paused again by the next risk detection check.